**Q: New to this plugin. What does report-builder's default report page actually look like?**

The default in the Small Business plugin's report-builder skill is what Anthropic calls a visual artifact: an HTML page in the house style. The summary's three findings open the page in their own panel. Each headline metric appears as a stat tile, with its comparison as the context line. Grouped rows, such as by location, product or rep, form a table with right-aligned tabular-nums.

Any metric measured versus target carries a status pill with one of three states: good means on target, warn means slipping, and critical means missed. Sources marked "n/a" because they returned nothing go in one quiet footer line.